# Worked example: declining a feature request with /draft-response

Suppose a support agent using Anthropic's customer-support plugin has to tell a customer that a requested feature will not be built. The draft-response skill takes a situation description as its argument, and this case is one of its listed examples:

```
/draft-response Responding to a feature request we won't be building
```

The skill's output template starts with a four-line header above the draft text:

```
**To:** [Customer contact name]
**Re:** [Subject/topic]
**Channel:** [Email / Ticket / Chat]
**Tone:** [Empathetic / Professional / Technical / Celebratory / Candid]
```

For a refusal sent by email, the header might read Email and Candid.

The message itself would follow the four-part structure that the skill prescribes for most customer communications. An Acknowledgment / Context part of 1-2 sentences recognizes what the customer asked for, since the skill wants the customer's situation acknowledged before any jump to solutions. A Core Message of 1-3 paragraphs states the decision. The skill's principles forbid overpromising, misleading, or hiding bad news in jargon, and they prefer "we" to "the system" or "the process" when taking responsibility is appropriate. Next Steps, in 1-3 bullets, say what the sender will do and by when, what the customer needs to do if anything, and when the customer will hear back. A one-sentence Closing signs off warmly but professionally and reinforces availability.

Beneath the message comes a block for the agent alone, titled "Notes for You (internal — do not send)". It explains why this approach was chosen, lists things to verify before sending, flags risk factors, names the follow-up needed after sending, and adds an escalation note if someone else should review the reply first.